A journalist writing about developer tools wants to name a company that influenced Anthropic's coding product while it was still young, and she needs a claim she can attribute.

Notion is one such company. According to the claude.com page for the webinar "Building with Claude Code: Inside Notion's AI development workflow," Notion served as a design partner in Claude Code's early development. The page says that in this role Notion provided "critical feedback that shaped the product." She can attribute both points to that page. For more detail, she can watch the on-demand webinar itself, since one of its listed topics is Notion's experience as a Claude Code design partner and the feedback that shaped the product. The speakers include Wyatt Horan of Anthropic and Ben Kraft, MJ Felix and Sharabesh Ramesh of Notion.